**Newer agent took my old subagent's name, but the old one is still running. How does Claude reach it?**

By agent ID. In Claude Code, the `to` field of the `SendMessage` tool accepts either a name or an agent ID, and Claude received the earlier agent's ID when it spawned that agent. While the earlier agent is still running, Claude addresses it with that ID.

The name no longer works for this purpose because it now points to the newer agent. If the name reached the earlier agent previously in the conversation, Claude Code refuses a send to it and reports which agent the name reaches now.